**Q: Our `claude -p` job used to run the `headersHelper` from the project's `.mcp.json` with no trust step at all. Did something change, or am I misremembering?**

You remember correctly. Before Claude Code v2.1.238, a `claude -p` or SDK session ran the header-generating commands of project `.mcp.json` and local-scope MCP servers without checking trust. Interactive sessions were also looser in those versions: they ran the helpers once you had trusted a parent folder.

From v2.1.238 on, Claude Code runs such a helper only after the project directory that declares the server is itself trusted. You can accept the trust dialog for that directory, or skip the dialog by setting `projects["<path>"].hasTrustDialogAccepted` to `true` in `~/.claude.json`, where `<path>` is the folder Claude Code keys the trust on.